**Q: I'm building a little internal dashboard of our Claude API keys. What details come back for each key, so I know which columns I can show?**

In the example response for List API Keys (`GET /v1/organizations/api_keys`, beta organization reference), each object in `data` has eleven fields: `id`, `created_at`, `created_by`, `expires_at`, `key_type`, `name`, `partial_key_hint`, `principal`, `scope`, `status` and `type`.

```json
{
  "id": "apikey_01BcDeFgHjKmNpQrStUvWxYz",
  "created_at": "2024-10-30T23:58:27.427722Z",
  "created_by": {"id": "user_01WxYzAbCdEfGhJkMnPqRsTu", "type": "user"},
  "expires_at": "2024-10-30T23:58:27.427722Z",
  "key_type": "user",
  "name": "Developer Key",
  "partial_key_hint": "sk-ant-api03-R2D...igAA",
  "principal": {"type": "user_actor", "user_id": "user_01WxYzAbCdEfGhJkMnPqRsTu"},
  "scope": {"type": "workspace", "workspace_id": "wrkspc_01AbCdEfGhJkLmNpQrStUvWx"},
  "status": "active",
  "type": "api_key"
}
```

`created_by` is a nested object with its own `id` and `type`, so flatten it for a table column. The top-level `type` is `"api_key"`.